Picture a Python service that calls `claude-opus-4-6` with `max_tokens=16000` and `thinking={"type": "enabled", "budget_tokens": 10000}`, and whose owners no longer want to pick the budget themselves. Rewritten with the Anthropic Python SDK for Claude Opus 5.6, the call leaves the amount of reasoning to the model and guides depth through effort, with `high` standing in as a sample level:

```python
client = anthropic.Anthropic()

client.messages.create(
    model="claude-opus-5-6",
    max_tokens=16000,
    thinking={"type": "adaptive"},
    output_config={"effort": "high"},
    messages=[{"role": "user", "content": "..."}],
)
```

The request has now moved from extended thinking to adaptive thinking.